Users of Fatima's chat app say it quits after a single message. Claude Code offered her a believable cause, she patched it, and the bug stayed. A lone agent tends to settle on one plausible explanation, and sequential investigation anchors on whichever theory came first.

Claude Code agent teams counter this. In this experimental feature, enabled with `CLAUDE_CODE_EXPERIMENTAL_AGENT_TEAMS=1`, a lead session spawns teammates who message each other directly. Fatima makes them adversarial, so each pursues its own theory and attacks the rest:

```text
Users report the app exits after one message instead of staying connected.
Spawn 5 agent teammates to investigate different hypotheses. Have them talk to
each other to try to disprove each other's theories, like a scientific
debate. Update the findings doc with whatever consensus emerges.
```

A theory that withstands several independent attempts to disprove it is much more likely to be the real root cause.